**Capital letters in a Google Cloud label**

Copying from a spreadsheet that shows IDs in uppercase, the developer of a bike-rental assistant prepares a Google Cloud key for Anthropic to use. The test in the Claude Console ends in **Connection failed**.

Customer-managed encryption keys (CMEK) let Anthropic use a key from the customer's key management service. On Google Cloud KMS, verification fails for three reasons:

- **Wrong organization label.** The key needs the organization label, holding the Anthropic organization ID in lowercase.
- **Domain restricted sharing.** This organization policy blocks the grant to Anthropic's service account, and the fix is to add an exception.
- **Disabled or destroyed key version.** The key's primary version must be enabled.

Given where her ID came from, the label's letter case is the natural first check, followed by the organization policy and the primary version.